**Q: I run our Salesforce org and our beta request was accepted. Can I flip on Salesforce in Claude myself?**

Only if you also hold Primary Owner or Owner access for the Claude organization. Enabling Salesforce in Claude involves two tasks on the Claude side: choosing the plugin's installation preference and configuring the Salesforce MCP connector. Both require one of those two roles.

If you have neither role, your part as Salesforce admin is to complete the setup instructions from the acceptance email, turn on the Salesforce MCP server, and send the External Client App's consumer key and consumer secret to a Claude Primary Owner or Owner, who finishes the job. The plugin is in beta on all paid Claude plans for Salesforce-approved organizations.